**`group_by=["service_tier"]` with workspace and key filters (Python)**

`group_by=["service_tier"]` makes the beta Usage and Cost Analytics API on Claude Platform return one row for each service tier. Combined with the `workspace_ids` and `api_key_ids` filters, it limits those rows to one workspace and one API key. No time bucket is set in this Python SDK call, so each row covers the whole week.

```python
client = anthropic.Anthropic()

rows = client.beta.organization.analytics.usage.list(
    starting_at="2026-09-01T00:00:00Z",
    ending_at="2026-09-08T00:00:00Z",
    workspace_ids=["wrkspc_01JwQvzr7rXLA5AGx3HKfFUJ"],
    api_key_ids=["apikey_01Rj2N8SVvo6BePZj99NhmiT"],
    group_by=["service_tier"],
)

for row in rows:
    print(f"{row.group.service_tier}: {row.usage.total_tokens}")
```

The tier is read from `row.group.service_tier` and the token count from `row.usage.total_tokens`.